A nonprofit's grants officer wants a recurring report of applications due next month, and she would rather not calculate calendar boundaries on every run.

Notion's relative date filters do that work. The notion-api skill in Anthropic's claude-tag-plugins repository describes a `date` property's value as `{start, end?, time_zone?}` and lists its conditions: `equals`, `before`, `after`, `on_or_before`, `on_or_after`, `is_empty` and `is_not_empty`, plus the relative `past_week`, `past_month`, `past_year`, `this_week`, `next_week`, `next_month` and `next_year`. The relative conditions take `{}` as their value, so her condition carries no date at all:

```json
{"next_month": {}}
```

The `created_time` and `last_edited_time` properties also use date conditions. She can apply `past_week` to `last_edited_time` to see which applications changed recently.